Students in a university computing lab keep installing code-running add-ons for Claude Code, and Hannah, the lab administrator, has been removing them by hand every Friday.

Those add-ons are mods, plugins that run code inside Claude Code, on by default in v2.1.286 and later. Claude Code's built-in guard, a policy mod loaded ahead of every mod a user installs, has an option for this. While `allowManagedModsOnly` is unset, users' own mods run. Hannah sets it in managed settings:

```json
{
  "pluginConfigs": {
    "cc-plugin-sec-default@builtin": {
      "options": { "allowManagedModsOnly": true }
    }
  }
}
```

With the value `true`, only the organization's mods and mods built into Claude Code, such as `AGENTS.md` support, run their hooks. Claude Code refuses every other mod, including one a user installed or named with `--plugin-dir`. If no mod counts as the lab's, no installed mod runs its hooks.